`CLAUDE_CODE_EMIT_SESSION_STATE_EVENTS`, when set to `1`, adds `session_state_changed` messages to Claude Code's message stream. Each of these messages carries the session's state. The variable works only through the Agent SDK, or on the command line with all three of `--print`, `--output-format stream-json`, and `--verbose`:

```bash
export CLAUDE_CODE_EMIT_SESSION_STATE_EVENTS=1
claude --print --output-format stream-json --verbose
```